A developer at a scheduling company has finished connecting Claude to her product's live data and tools. She knows the best ways to use the product and asks how much remains to get Claude following them each time.

Anthropic's "Complete Guide to Building Skills for Claude" speaks to builders in her position. Her connection is an MCP server, the piece that links Claude to a service and provides real-time data access and tool invocation. The guide tells builders who already have a working MCP server that they have "done the hard part." Skills, folders of instructions built around a SKILL.md file, are the knowledge layer on top. They capture the workflows and best practices that the builder already knows, so that Claude can apply them consistently. Her remaining work is to write that knowledge down as a skill.